An application's server that pairs Claude with a Model Context Protocol (MCP) server sends Claude two things together: the user's question and the tools available for answering it. The server therefore needs the tool list first. It gets the list after the user's query arrives by asking the MCP client, which exchanges ListToolsRequest and ListToolsResult messages with the MCP server. This earlier stage is called tool discovery.